Suppose your organization's managed settings configure prompt spell checking in Claude Code and your own `~/.claude/settings.json` configures it too, perhaps with `"language": "en_GB"`. The two blocks are not combined field by field: Claude Code takes the entire block from the highest tier that defines it. User and managed settings are also the scope for this feature, unlike keys that may go in any settings file, including project and local ones. The key that follows these rules is `spellcheck`.